One Claude Consumption Unit (CCU) always costs $0.01 USD. A hundred of them represent $1.00 USD of fees owed after discounts, calculated at the prices in the API section of the Claude pricing page (claude.com/pricing#api). On Claude Platform on AWS and Claude in Microsoft Foundry, a negotiated discount leaves this price untouched. It is applied when token usage is converted to CCUs, and the visible effect is that fewer CCUs are metered.